Moving a large codebase from one programming language to another can be broken into six steps. First the map and the rules are created, then the rules are stress-tested, then everything is translated. The last three steps are to compile, to run it and to match behavior. This is the process run by the skill named `code-migration`, whose file `skill/SKILL.md` ships in Anthropic's repository `anthropics/code-migration-kit-with-claude-code`.